**Limits and considerations for `tags.claude_apps` groupings**

The `tags.claude_apps` grouping, which reports Usage and Cost Analytics API data by tag across projects, chats and sessions, comes with limits. They become relevant when a request's date range changes or when another dimension joins the grouping, so review them first. Reports with chat and session tags also inherit the considerations that apply to a report by project tag. All of this concerns a beta feature for eligible Claude Enterprise organizations.